When a Claude API response is waiting for your code to run a client tool, re-sending the assistant content alone is not the way to continue. The next request includes that response plus a new user message carrying `tool_result` blocks for the client calls. You can recognize the situation from `stop_reason`: a waiting client call rules out `pause_turn`, and the value you see is `tool_use`.